Lead Maintainers may vote on an MCP (Model Context Protocol) proposal, emeritus members may not, and the list is the current Core Maintainer group as it stands at the moment voting begins. That list is written into a record along with the closing time and the exact revision being decided. The record belongs to the seven-calendar-day vote established by SEP-3398 (accepted 2026-10-14), which the named maintainer sponsor starts in the maintainer Discord server once the presentation is over and links from the proposal's pull request.